Pods that grade student essays for an online school run on Google Kubernetes Engine (GKE) with Workload Identity, and the lead developer wants Anthropic to refuse any request for API access that comes from nodes outside the grading project.

Anthropic's Workload Identity Federation (WIF) handles this inside the federation rule, the resource that decides which Google-signed identity tokens can be exchanged for a short-lived Claude API access token. When scoping the rule's `match` block, the developer adds a `condition` that tests the project ID claim:

```text
claims.google.compute_engine.project_id == "my-project"
```

With the school's own project ID in place of `my-project`, the rule is restricted to that one project's nodes. The project pin is meant for Google identity tokens requested with `format=full`, so the pods should include that parameter whenever they ask the metadata server for a token.